**Postmortem: four defects in a first Claude Managed Agents approval service**

A team built a service that answered tool approval requests for Managed Agents sessions. In this flow the server marks a tool-use event with `evaluated_permission === 'ask'`, and the client replies with a `user.tool_confirmation` event. Before launch the team found four mistakes.

**One reply for a batch of calls.** The service assumed that a single confirmation would cover everything pending. When the agent had three calls awaiting approval, only the first was answered. Each tool-use event marked `'ask'` needs its own confirmation, so three pending calls require three.

**An approved custom tool that never ran.** An operator allowed an `agent.custom_tool_use` call to a ticket-lookup tool, and no lookup took place. Allowing a custom tool call does not execute it, because running custom tools remains the client's work. The fix invoked the tool after every `'allow'`.

**A 400 from an unnecessary confirmation.** The service replied to every tool-use event it saw. One call under `permission_policy: { type: 'auto' }` had been denied by the server: `evaluated_permission` was `'deny'` and `evaluation.evaluated_permission.reason_code` was `'high_risk'` (the other code for such denials is `'indeterminate'`). Calls denied this way stay outside the confirmation flow. The agent had received an error tool result and the session was still running, so nothing needed an answer.

**The wrong identifier.** A helper expected a `toolu_...` string for `tool_use_id`. The correct value is the tool-use event's own `event.id`, typically beginning with `sevt_`. The corrected TypeScript send reads:

```ts
await client.beta.sessions.events.send(session.id, {
  events: [{ type: 'user.tool_confirmation', tool_use_id: event.id, result: 'allow' }],
})
```